A single 4-minute quiz stands between the final lesson and the completion badge in Claude Academy's beta course on human-agent teamwork. There are no other quizzes in it: this one is numbered 1 of 1, and the completion badge is listed right after it. The course that ends this way is "Building effective human-agent teams (beta)".